Starting a hot-air-balloon booking assistant, a developer wants to hand Claude a plain Java class, `GetWeather`, as a callable function and is unsure which imports the first request needs.

Class-based tool calling in the Anthropic Java SDK uses the beta message types from `com.anthropic.models.beta.messages.*`. `Model` is the exception and comes from `com.anthropic.models.messages.Model`. The request is sent through `client.beta().messages().create(...)`, which returns a `BetaMessage`:

```java
import com.anthropic.client.AnthropicClient;
import com.anthropic.client.okhttp.AnthropicOkHttpClient;
import com.anthropic.models.beta.messages.*;
import com.anthropic.models.messages.Model;

AnthropicClient client = AnthropicOkHttpClient.fromEnv();

MessageCreateParams.Builder createParamsBuilder = MessageCreateParams.builder()
    .model(Model.CLAUDE_OPUS_5_6)
    .maxTokens(2048)
    .addTool(GetWeather.class)
    .addUserMessage("What's the temperature in New York?");

BetaMessage response = client.beta().messages().create(createParamsBuilder.build());
```

With these imports, `MessageCreateParams` is the beta class, whose builder has an `addTool()` method that takes a tool class. The SDK derives the tool's name from the class name and its parameters from the class's fields.